Drafting a one-page guide for new hires, a trainer at a pharmacy chain writes, "Anything Claude does on your own laptop falls under our health data agreement." A colleague thinks the sentence is too broad.

The colleague is right. In a Claude Enterprise organization, the HIPAA configuration brings Claude Code (local mode) and Cowork (local mode) under the Business Associate Agreement (BAA) with Anthropic, and "local mode" has a narrow definition. It means a session that runs on a member's own computer in one of three places:

- Claude Code in the terminal
- Claude Code in the Code tab of Claude Desktop
- Cowork in Claude Desktop

Running on the laptop is only half of the test. The Claude Code extensions for VS Code and JetBrains also run on a member's computer, yet they are not local mode and are not covered. The guide should name the three places.